Claude Tag sessions in Slack channels run without the server-managed settings that a Claude for Teams or Claude for Enterprise Owner configures for Claude Code on claude.ai. The cause is the kind of credential behind those sessions, which has no link to an individual member. Any Claude Code session authenticated this way misses the delivered settings. That credential is called an organization service key.